# Flashcards for SDK developers calling Claude through AWS

**Front:** Which SDK client talks to Claude Platform on AWS, the offering that Anthropic operates, and what is its status?
**Back:** `AnthropicAWS`, which is in beta.

**Front:** How is that client spelled in TypeScript, C# and Go?
**Back:** `AnthropicAws` in TypeScript, `AnthropicAwsClient` in C#, and `anthropicaws.NewClient()` in Go.

**Front:** How is it spelled in Java, PHP, Ruby and Rust?
**Back:** `AwsBackend` in Java, `Anthropic\Aws\Client` in PHP, `Anthropic::AWSClient` in Ruby, and `aws::Client` in Rust.

**Front:** Which clients serve the two AWS-operated Amazon Bedrock offerings?
**Back:** `bedrock-mantle` uses `AnthropicBedrockMantle`. `bedrock-runtime` uses `AnthropicBedrock` or the Bedrock SDK.

**Front:** Which authentication method is common to Claude Platform on AWS and both Bedrock offerings?
**Back:** AWS IAM with SigV4, the AWS request-signing method.

**Front:** A service prefers API keys. Which key goes where?
**Back:** Claude Platform on AWS expects a Claude Platform on AWS API key. Both `bedrock-mantle` and `bedrock-runtime` expect an Amazon Bedrock API key.

**Front:** How does a request ask for a beta feature on Claude Platform on AWS?
**Back:** It sends `anthropic-beta` headers, which pass through, subject to some feature limitations.

**Front:** How does the same request differ on Amazon Bedrock?
**Back:** Only the beta features that Bedrock supports can be used. On `bedrock-mantle` they are named in the `anthropic-beta` header. On `bedrock-runtime` they are named in the `anthropic_beta` field, written with an underscore, inside the InvokeModel request body.